**HIPAA status of message threads on Claude Platform?**

*Filling in a feature comparison table. What goes in the HIPAA column for threads?*

Put "not eligible." Message threads are the beta Messages API feature (header `message-threads-2026-08-12`) that keeps a conversation on the server briefly, and `/v1/messages` requests with `thread` are not HIPAA eligible. Threads also don't support organizations that have HIPAA readiness enabled. The API rejects most unsupported thread requests with a 400 error and the code `thread_unsupported_request`. When `error.details.unsupported` is present, the value `hipaa` means the organization has HIPAA readiness enabled. The alternative in that case is to send the full conversation without `thread`.